Whether you run on Claude Platform on AWS, Claude Platform, or Claude Models on Google Cloud (Anthropic managed), attaching your own customer-managed key to a workspace does more than set its encryption. So does switching on the Enterprise Frontier Safeguards (EFS) beta there. Either action starts a permanent record, for that single workspace, of Anthropic personnel access to covered data. The record's name is Access Transparency. If you offer EFS to customers, the organization that carries their traffic follows other rules.